A graduate student writing her thesis wants a timer running while she drafts, a cap on how long she spends in certain apps, and the ability to move her morning alarm when her schedule shifts. She also worries about making a change by mistake and being stuck with it.

The Superclock plugin in the Claude marketplace includes a skill called `superclock-alarms` that covers this ground. It sets, changes and removes real alarms on her iPhone. It starts and stops timers and sets limits on time in apps. It also lets her see changes and undo them, which handles the mistaken edit, and it can send feedback. One boundary applies to her app cap: Superclock cannot pick which apps a limit counts.